**Can someone show a complete follow-up request body for a tool call where Claude's thinking text was blank?**

In the Claude API, `messages` needs three entries: the user's question, the assistant's `content` array as received, and a `user` message carrying the result.

```json
{
  "messages": [
    { "role": "user", "content": "What's the weather in Paris?" },
    {
      "role": "assistant",
      "content": [
        { "type": "thinking", "thinking": "", "signature": "EqMBCkYICxIM..." },
        {
          "type": "tool_use",
          "id": "toolu_01CswdEQBMshySk6Y9DFKrfq",
          "name": "get_weather",
          "input": { "location": "Paris" }
        }
      ]
    },
    {
      "role": "user",
      "content": [
        {
          "type": "tool_result",
          "tool_use_id": "toolu_01CswdEQBMshySk6Y9DFKrfq",
          "content": "20°C, sunny"
        }
      ]
    }
  ]
}
```

Two details matter here. The `tool_use_id` in the `tool_result` block repeats the `id` of the `tool_use` block it answers. And the `thinking` block stays in place ahead of the call, `signature` included, although its text is an empty string.